**Q: Am I right that the Zoom Phone Dashboard endpoints only use read scopes, with nothing for write, update or delete?**

Yes. The granular OAuth scopes reference in the partner-built Zoom plugin for Claude (anthropics/knowledge-work-plugins) lists every Zoom Phone Dashboard endpoint with a scope that begins with `phone:read:`, and each one appears in both an `:admin` and a `:master` variant. "Get call QoS" is a typical entry, using `phone:read:call_qos:admin` or `phone:read:call_qos:master`. The remaining Dashboard endpoints, which cover call logs, past call metrics, location listings and emergency service listings, follow the same pattern with their own resource names in the third position of the scope string.